**Q: I assumed an AI-built spreadsheet would be hardcoded numbers with no visual conventions. In Claude Academy's financial modeling example, could you tell inputs from calculations?**

Yes. The Excel model that Claude built in that example had functional formulas throughout, and its color coding followed private equity standards. Blue marked inputs, black marked calculations, and green marked cross-sheet references, meaning formulas that draw on another sheet. On the Financial Model sheet, the 5-year projections used blue-text assumption cells, and the calculations ran automatically through the P&L and cash flows. A reviewer looking for the assumptions to check or change would go to the blue cells.